The portfolio-rebalance-review skill in Anthropic's Claude for Financial Advisors plugin takes no position on suitability. Its instructions have Claude frame each drift, risk and concentration figure strictly as within or outside its governing reference (for example, the client's IPS band), never as good or bad. The restriction extends to the prose surrounding the numbers: the Executive Summary, the notes and the chat reply describe and do not characterize. The Executive Summary, written in Step 6, is still required to say what matters most.